**`trustBootstrapDelivery`**

`trustBootstrapDelivery` is a Claude Desktop configuration key that overrides the default consent behavior for values delivered by a bootstrap server, the organization's endpoint for per-user configuration. It works in either direction: it can make the app trust values where it would otherwise prompt, or prompt where it would otherwise trust. The app accepts the key from device management or from the local configuration file only, and never from the bootstrap response itself.